The `tools` field of `MessagesRequest`, the request struct in the Rust version of the Model Context Protocol (MCP) "Build an MCP client" tutorial, carries the connected MCP server's tools. The `request_model` helper fills it from `self.tools` on every call to Anthropic's Messages API, not only the first one, so that Claude can keep calling those tools across turns.

```rust
let request = MessagesRequest {
    model: MODEL_ANTHROPIC,
    max_tokens: MAX_TOKENS,
    messages,
    tools: &self.tools,
};
```